When a crisis hits a research project, the file to open is `Adversity_Playbook.pdf`; when progress stalls, it is `Parameter_Strategy.pdf`. Two further files follow a fixed schedule, with `Risk_Matrix.xlsx` refreshed every quarter and `Decision_Tree.pdf` every month. Together these four make up the living documents, the planning files meant for continued use during a project, in the deliverable package of Skill 9, the Meta-Framework of the scientific-problem-selection skill in Anthropic's bio-research plugin (knowledge-work-plugins repository).